**Q: Surely Azure Key Vault records it automatically whenever Anthropic wraps or unwraps with our Claude CMEK key?**

Don't count on that. For a vault that holds a customer-managed encryption key (CMEK) for Claude Platform or Claude Enterprise, the audit trail depends on a diagnostic setting that you have on the vault, covering the `AuditEvent` log category. If the vault has no such setting, Anthropic's operations on your key leave no audit trail at all.

The `AuditEvent` diagnostic setting is one of the Azure prerequisites for CMEK, so confirm that the vault has it before you create the key and grant Anthropic access.